Renée's company has changed its negotiating position on a contract clause, and the answers she gave her legal plugin during setup are now out of date. She wants to find where they were saved and correct them.

Each plugin in Claude for Legal, from Anthropic's repository anthropics/claude-for-legal, learns the user's playbook through a setup interview and writes it to a practice profile file:

```
~/.claude/plugins/config/claude-for-legal/<plugin>/CLAUDE.md
```

Every skill in the plugin reads from that file, so it is the place where the correction belongs. The repository's QUICKSTART.md says the profile belongs to the user and lists three ways to change it: edit the file, re-run setup, or tell a skill to update it. Renée uses `commercial-legal`, so that name replaces `<plugin>` in her path.